`eager_input_streaming` is set to `true` on an individual user-defined tool to give that tool fine-grained streaming on Claude Opus 5.6:

```text
eager_input_streaming: true
```

In Messages API code migrating from Claude Opus 4.5 or Claude Opus 4.1, it replaces the `fine-grained-tool-streaming-2025-05-14` beta header. Add it to each user-defined tool that needs fine-grained streaming. Once a request no longer uses any beta feature, send it with the SDK's standard Messages method.